**Q: Tracking chat file downloads in the Zoom Video SDK for Web. Which event, and when is the file usable?**

The event is `chat-file-download-progress`, registered on the main client with `client.on`. Its payload carries `fileName`, `progress`, `status` and `fileBlob`. The chat guide in the Zoom plugin for Claude treats the file as ready only when two conditions hold together: `status` is `'success'` and `fileBlob` is present. At that point the example creates a URL from the blob.

```javascript
client.on('chat-file-download-progress', (payload) => {
  const { fileName, progress, status, fileBlob } = payload;

  console.log(`Download ${fileName}: ${progress}%`);

  if (status === 'success' && fileBlob) {
    const url = URL.createObjectURL(fileBlob);
  }
});
```